"MEMORY PROTOCOL" is the heading of a block of instructions that the Claude API places in the system prompt whenever a request's `tools` list contains the memory tool, the client-side tool that lets Claude keep files under `/memories` between conversations. The inserted text starts with these two lines:

```text
IMPORTANT: ALWAYS VIEW YOUR MEMORY DIRECTORY BEFORE DOING ANYTHING ELSE.
MEMORY PROTOCOL:
```

The insertion is automatic. Your application declares the tool and has no need to copy this wording into its own prompt.